A 400 error on an attempt to start a tool-free session in Claude Managed Agents can come from skills that the session still has. Those skills may be inherited from the agent or supplied in the override, and either way they need the `read` tool. What counts is the effective `skills` value, the one in force after the per-session changes. While it is non-empty, clearing `tools` in the `agent_with_overrides` object is refused.